**12.5-minute requests, then `504`s. Which setting?**

*Claude Code turns fail after long thinking behind our Claude apps gateway. The upstream isn't `provider: anthropic`. Our proxy logs one or two 12.5-minute requests, then many `504`s.*

Raise `CLAUDE_STREAM_IDLE_TIMEOUT_MS` in a gateway policy in `gateway.yaml`, for example:

```yaml
managed:
  policies:
    - match: {}
      cli:
        env:
          CLAUDE_STREAM_IDLE_TIMEOUT_MS: "1800000"
```

Pick a value that covers your longest thinking pause, or start with `1800000`. Add the entry to each policy that already delivers Claude Code settings to those developers, under its existing `code`, `cli`, or `settings` key. By default, the first policy that delivers settings turns off most MDM and `managed-settings.json` settings. Restart the gateway, then have developers restart Claude Code. A `provider: anthropic` upstream follows a separate procedure.